Three tutors and a judge: that is the design a developer proposes for a Spanish-grammar app. Every learner question would go to three agents, and a fourth would pick the best explanation.

Claude Managed Agents (beta) does offer multiagent sessions, in which a coordinator agent delegates to a roster of subagents, but they are meant for work that splits into independent pieces. An agent that takes questions one at a time, such as a tutoring solver, a document Q&A agent or a support agent, should work out each answer itself. Extra solvers, checkers, voters or auditors that redo or grade the same answer multiply the cost of every reply.

The grammar tutor becomes a single agent with good reference material and a `system` prompt instruction to check its work before replying. A checker can still be built if one is explicitly wanted, with its added cost on every answer understood.